Helping users "move beyond claims to evidence" is the purpose that one Claude marketplace listing gives for putting trustworthy, validated research first. The mechanism it credits is a proprietary ranking model that is based on citations and operates behind the scenes. The listing is Scite's, and this description of the ranking model is the listing's own claim.